The client-side MCP helpers in the Anthropic SDK come as a set of four conversions, each taking a Model Context Protocol (MCP) object from a client you manage yourself:

- MCP tools become Claude API tools for the SDK's tool runner, which handles tool execution automatically.
- MCP prompt messages become messages in Claude API format.
- An MCP resource becomes a Claude API content block.
- An MCP resource becomes a file object for upload.

Resources therefore have two possible outputs, while tools and prompt messages have one each.